What does this case ask for, and which answers count as correct? Taken as a whole, can these cases separate one system from another? A reviewer of a Claude API eval (a scored test suite for comparing models, prompts or configurations) needs answers to both the per-case questions and the whole-set question. In an eval health audit, these concerns are gathered under task design, the group that asks whether the cases are right.